`/memory-management` ships with the Productivity plugin for Claude. It is a two-tier memory system that lets Claude save what it learns about how a person works. In the "Write in my voice" workflow in Claude Cowork, the person builds their own `/my-voice` skill, a saved profile of their writing style, on top of it. The plugin supplies the memory system, while `/my-voice` is something the person creates.